**Sales-side and purchasing-side playbooks compared**

The practice profile written by the cold-start interview of Anthropic's commercial-legal plugin (claude-for-legal repository) holds two separate playbooks of contract positions, because the side a company sits on alters every position. The profile marks the active side as sales, purchasing or both.

| | Sales side | Purchasing side |
|---|---|---|
| What the company does | Sells its products or services | Buys from third-party vendors or suppliers |
| Its role | Vendor | Customer |
| Whose paper, usually | Its own | The counterparty's |
| Option that builds the side if unconfigured | `--side sales` | `--side purchasing` |

The full commands for building a side that has not been configured yet are:

```
/commercial-legal:cold-start-interview --side sales
/commercial-legal:cold-start-interview --side purchasing
```

**What the two share.** Each playbook has the same six subsections: Limitation of liability, Indemnification, Data protection, Term and termination, Governing law and venue, and "The one thing".

**Where they differ.** The purchasing playbook is calibrated to what the company accepts from vendors, not to what it offers customers. In the sales playbook, "The one thing" is the deal-breaker that the user named for sales-side deals, and every sales-side review checks it first.

**How a skill chooses.** Any skill that reviews a contract against the playbook must begin by working out which side the company is on. Whose paper the contract is on usually settles the question: a counterparty buying the company's product means sales-side, and the company buying the counterparty's product means purchasing-side. When the answer isn't obvious, the skill asks. The profile's rule on mixing is absolute: "Never apply a sales-side position to a purchasing-side contract or vice versa."